**Changing the Claude Code advisor without editing JSON**

Most people choose the model behind Claude Code's server-side advisor tool from a menu rather than a file. That menu shows what is selected now, which models are able to advise, and a **No advisor** entry, and it appears when you run `/advisor`. Your choice is stored as `advisorModel` in the user settings file, `~/.claude/settings.json`. It isn't stored if you chose from a Remote Control client or while the session was attached to a remote worker; in those cases only the current session is affected. Note the deprecation: the advisor begins turning off in January 2027.